**Why MCP prompts are useful**

Model Context Protocol (MCP) prompts, which are server-defined sets of user and assistant messages, are reusable and parameterized. The instructions stay consistent from one request to the next, while variables let the client customize each use, for example by passing a different document ID. They are particularly useful for complex workflows in which the AI must receive properly structured instructions every time.